Renaming one of `Read.md` and `read.md` in a repository removes a cause of `scan_invalid_archive`, the reason given when a content scan refuses or cannot process a plugin version's archive. The fix becomes a stored version only at the next synchronization. No Claude Plugins API request starts that synchronization, but a person who manages the marketplace can do so in claude.ai. This is the route for any plugin in a marketplace synchronized from Git.